Both AWS and Google Cloud have two Claude offerings with separate Anthropic C# SDK packages, so the cloud vendor alone does not settle which one you need. On AWS, Amazon Bedrock takes `Anthropic.Bedrock` and Claude Platform on AWS (beta in this SDK) takes `Anthropic.Aws`. For Claude Models on Google Cloud, the Google managed offering uses `Anthropic.Vertex` and the Anthropic managed offering, whose client is in beta, uses `Anthropic.GoogleCloud`. Microsoft Foundry maps to `Anthropic.Foundry`.